**Q: I'm pretty new to this. I just bumped the Anthropic Python SDK from 0.x to v1. How can I find what broke without clicking through my whole app?**

Run a type checker, a tool that reads your code and reports type mismatches without executing it. Either `pyright` or `mypy` works. After the upgrade to v1, a type checker flags almost all of the SDK's breaking changes as errors, so its output serves as a migration checklist even if your project doesn't normally use one.

"Almost all" leaves some items to check yourself. One is tooling that hooks `httpx` directly, such as tracing or HTTP mocking libraries. The v1 SDK uses `httpx2` instead, and those tools silently stop seeing its requests until you point them at `httpx2`.